**Q: I'd like to know what phone number and address Schwab has for one of my clients, but they never appear in my prep documents. Will Claude tell me if I ask?**

Its instructions say to, yes. Under the Schwab read rules in Anthropic's Claude for Financial Advisors plugin, when the advisor asks what contact details Schwab has on file for a client, Claude gives the ones Schwab returned.

Their absence from your documents is intended. Schwab returns email addresses, phone numbers and mailing addresses in full, in account profiles, document preferences and the status feed. The rules tell Claude to leave these out of every field and document unless the advisor asked for them.